Printing a Claude API response header such as `anthropic-ratelimit-requests-remaining` from C# takes two steps. The call first goes through `WithRawResponse`, so that the Claude C# SDK returns the HTTP response. The header is then looked up by name, with its values delivered through an `out` variable, and the method that performs this lookup is `TryGetHeaderValues`.

```csharp
using var response = await client.WithRawResponse.Messages.Create(new MessageCreateParams
{
    Model = "claude-opus-5-6",
    MaxTokens = 1024,
    Messages = [new UserMessageParam { Content = "Hello" }],
});

if (response.TryGetHeaderValues("anthropic-ratelimit-requests-remaining", out var values))
{
    Console.WriteLine(string.Join(", ", values));
}
```